Typically 2–4% of enterprise value is the range given for transaction costs in a private equity deal, and those costs lower Day 1 equity value, so they should not be left out of a returns model. Planned dividend recaps or interim distributions belong in the model too, since they have a significant effect on internal rate of return (IRR). The cost range and both cautions come from the returns-analysis skill that Anthropic publishes in its anthropics/financial-services repository.